Generic answers are what AIs tend to produce when they know nothing about a scientist's work, so context has to be supplied. Two decisions come earlier, before any work is handed over: how the collaboration will run, and which data the scientist is comfortable sharing. This guidance comes from the first two parts of AI Fluency for Scientists, a Claude Academy course in beta.